**Reviewer's checklist for pages 2-5 of an earnings update draft**

Four one-page sections fill pages 2-5 of the report template in the earnings-analysis skill, found in Anthropic's anthropics/financial-services repository. These questions test a draft against it.

*Revenue Analysis.* Does the page explain why total revenue beat or missed? Is revenue split by segment, geography or product, with year-over-year (YoY) and sequential trends? If the company gave guidance, is revenue compared with it? The Quarterly Revenue Progression table should run from Q[X-3] to Q[X], four quarters ending with the one reported, and show total and segment revenue with YoY and quarter-over-quarter change.

*Profitability Analysis.* Are gross margin drivers and trends, operating margin, and below-the-line items such as interest and tax all discussed? Is adjusted EPS reconciled to GAAP EPS? In the Margin Analysis table, gross, operating and net margin need four quarters each and a YoY change in basis points, with key drivers listed beneath as + or -.

*Business Metrics.* Are the metrics the ones that the company itself emphasizes, for example customer count, ARPU (average revenue per user), units or store count? Does the text cover expectations, trends and outlook? The Key Operating Metrics table uses these columns:

```
                        Q[X-3]  Q[X-2]  Q[X-1]  Q[X]    YoY Chg  Our Est  Var
```

*Guidance & Outlook.* Does the page say what guidance, if any, was given, and compare it with prior guidance and Street (analyst) estimates? Are achievability and key assumptions addressed? The guidance table is conditional on guidance having been provided. It lists new guidance, old guidance, change and Street for revenue and EPS, and a short "Our Take" follows it.